Shortcut, the spreadsheet tool from Fundamental Research Labs, uses Claude in a multi-agent architecture that can run 10+ Claude sub-agents simultaneously. When a user asks Shortcut to audit a complex workbook, the system spins off sub-agents, additional Claude agents that explore each sheet in parallel, similar to how Claude Code operates. They gather context and feed their findings back to a main agent. For a ten-sheet financial model, that might mean six to ten agents, each analyzing a different tab for errors, structural issues, and missing data.